**`runner.until_done()` with a memory tool object**

`until_done()` is the method you call on the Python SDK's tool runner to obtain the final message once the tool-use loop has finished. For the Claude API memory tool, the runner is given the tool object itself in `tools`:

```python
import anthropic
from anthropic.tools import BetaLocalFilesystemMemoryTool

client = anthropic.Anthropic()
memory = BetaLocalFilesystemMemoryTool(base_path="./memory")

runner = client.beta.messages.tool_runner(
    model="claude-opus-5-6",
    max_tokens=1024,
    messages=[{"role": "user", "content": "Remember that the demo moved to Friday."}],
    tools=[memory],
)

final_message = runner.until_done()
print(final_message.content)
```

The answer is in `content`. The runner belongs to the beta namespace, yet the memory tool itself asks for no beta header.